Tracking rule-level events from the Commerce Department's BIS calls for the Federal Register API, because the bureau's own news page, `https://www.bis.gov/news-updates`, exists only as HTML. Following HHS OCR presents a different gap: its items are included in the HHS-wide RSS, yet no feed specific to OCR exists. Both points come from the list of sources without feeds in the Regulatory Source Catalog for the reg-feed-watcher skill, found in the regulatory-legal plugin of Anthropic's claude-for-legal repository.